**Q: A colleague tells me that reading just the newest release notes isn't enough for a Zoom SDK upgrade, at least by the Zoom plugin's rules. Is she correct?**

She is. The SDK Upgrade Workflow in the partner-built Zoom plugin (anthropics/knowledge-work-plugins) closes with three operating rules, and the first is "Never assume only latest release notes are sufficient."

The second rule says to always process the intermediate releases between the customer's version and the target version. The third concerns production upgrades, where the workflow prefers the smallest-risk path over the fastest path. For an integration that is several versions behind, this means going through each release in between, and choosing the lower-risk route when a quicker one is also available.